**The MCP Inspector secret store**

The secret store is where the MCP Inspector puts sensitive OAuth material, and it is the OS keychain when one is reachable. It receives access and refresh tokens, client secrets and private keys, registration access tokens, identity provider (IdP) session tokens, and DPoP keys. None of these secrets are written to `oauth.json`, the file that holds only non-secret OAuth state such as discovery metadata and granted scope.